Two engineers on an online-course authoring tool disagree. One wants the conversation with Claude condensed exactly when an instructor finishes a module. The other wants it condensed whenever the history gets big, with nobody watching for the moment.

Claude Platform supports both. Compaction means replacing older conversation content with a summary, and it comes in two kinds that are supported side by side. With on-demand compaction, the developer decides when the summary is written, which matches the end-of-module idea. With threshold compaction, the API writes the summary automatically once input tokens reach a token threshold, which matches the hands-off idea.

Threshold compaction is in beta. In the Messages API it is enabled with the beta header `compact-2026-01-12` and the edit `{"type": "compact_20260112"}` inside `context_management.edits`, and it starts at 150,000 input tokens by default. The deciding question is who should pick the moment: the application or the API.